# Code review: a pull request that changes the team's Claude Code automation

**File 1: auto mode settings**

```json
{
  "autoMode": {
    "allow": ["<our custom rule>"]
  }
}
```

*Reviewer:* As written, this list replaces Claude Code's built-in one. The description says you want to add a rule, so include `"$defaults"`. Claude Code 2.1.118 (April 23, 2026) introduced that entry for `autoMode.allow`, `autoMode.soft_deny` and `autoMode.environment`, and it keeps the built-in rules next to custom ones:

```json
{
  "autoMode": {
    "allow": ["$defaults", "<our custom rule>"]
  }
}
```

**File 2: hook that needs an MCP tool**

*Reviewer:* The plan is to build a wrapper so the hook can reach an MCP tool. Consider the direct route first: 2.1.118 gave hooks the ability to invoke MCP tools themselves through `type: "mcp_tool"`.

**File 3: timing report**

*Reviewer:* The report labels `duration_ms` as "total wait". That label is wrong. The field was added to `PostToolUse` and `PostToolUseFailure` hook inputs in 2.1.119 (April 23, 2026), and it measures tool execution time without permission prompts or `PreToolUse` hooks. Please rename the column.

**File 4: nightly job using `--print`**

*Reviewer:* A comment here claims that print mode ignores the agent's tool lists. That stopped being so in 2.1.119, when `--print` began honoring the `tools:` and `disallowedTools:` frontmatter just as interactive sessions do. Note as well that `--agent <name>` started respecting the agent definition's `permissionMode` for built-in agents in that version. Remove the comment and require 2.1.119 or later on the job runner.